`claude-haiku-5-5` can be told to answer in the shape of a plain JSON schema, and so can `claude-sonnet-5`, `claude-sonnet-5-5` and `claude-sonnet-5-6`. The Opus options outside the 4 generation are `claude-opus-5`, `claude-opus-5-5` and `claude-opus-5-6`. Fable offers `claude-fable-5`, `claude-fable-5-1` and `claude-fable-5-2`, while Mythos offers `claude-mythos-preview`, `claude-mythos-5`, `claude-mythos-5-1` and `claude-mythos-5-2`. Several Claude 4-generation models are supported too. The Claude Platform capability they share is structured outputs with a raw JSON schema.